A session's token totals in Claude Managed Agents (beta) include tokens that the agent's own model did not produce when an advisor has been consulted. To see that share separately, read the usage of the advisor thread. Those tokens are priced at the rates of the advisor model, the model the primary thread asks for guidance mid-turn. Developers have no caching setup to do for these consultations, since advisor-side prompt caching is automatic.